**Planning a tool that fetches a screenshot or a document for Claude. Can the SDK tool runner carry that back?**

It can, through content blocks. A tool run by the beta tool runner in Anthropic's SDKs may return its result as text, image, or document blocks in place of a string, which makes multimodal results possible. A screenshot fits an image block, and a document fits a document block.

One condition applies: whether a tool returns a string or content blocks depends on the tool signature of the SDK you're using, so check the signature in your language before designing around it. When a tool returns a string, it becomes a single text content block, and structured data such as a JSON object or a number has to be encoded as a string first.